# Mock interview: regional routing for Claude on Bedrock in C#, Go and Java

**Interviewer:** A service calls Claude Opus 4.6 on Amazon Bedrock's `bedrock-runtime` endpoint with `global.anthropic.claude-opus-4-6-v1`. How do you move it to a regional endpoint, the kind labelled CRIS?

**Candidate:** I check two conditions. The new prefix has to be one that this particular model accepts, and the request has to go to an AWS region inside that prefix's coverage. For example, `us.` covers `us-west-2`, while `au.` covers `ap-southeast-2`.

**Interviewer:** Show me in the Anthropic C# SDK.

```csharp
using Anthropic.Bedrock;
using Anthropic.Models.Messages;

AnthropicBedrockClient client = new(
    await AnthropicBedrockCredentialsHelper.FromEnv()
    ?? throw new InvalidOperationException("AWS credentials not configured.")
);

var response = await client.Messages.Create(new MessageCreateParams
{
    Model = "us.anthropic.claude-opus-4-6-v1",
    MaxTokens = 256,
    Messages = [new() { Role = Role.User, Content = "Hello, world" }],
});
```

**Candidate:** `Model` meets the first condition. The second depends on `AWS_REGION`, which supplies the region, so I set it to `us-west-2`. The `?? throw` guard stops the program when no credentials are found.

**Interviewer:** And in Go or Java?

**Candidate:** Each relies on the default AWS credential provider chain and takes that same `us.` model ID. Go imports `github.com/anthropics/anthropic-sdk-go/bedrock`, and Java imports `com.anthropic.bedrock.backends.BedrockBackend`.

```go
client := anthropic.NewClient(
	bedrock.WithLoadDefaultConfig(context.Background()),
)
```

```java
AnthropicClient client = AnthropicOkHttpClient.builder()
    .backend(BedrockBackend.fromEnv())
    .build();
```

**Interviewer:** Any risks?

**Candidate:** Regional endpoints cost 10 percent more than global ones on Claude 4.5 and later models outside AWS GovCloud. I would also pin the SDK version, since the latest one sends API version `2026-10-21` by default. Models numbered 4.6 or lower don't support it on Bedrock and can return a 400 error.